**Anatomy of a Unanimous Written Consent in the `/written-consent` Skill**

A unanimous written consent lets a board or committee approve an action without holding a meeting. The `/written-consent` skill, part of the corporate-legal plugin in Anthropic's claude-for-legal repository, supplies a standard template for this document in Step 3. The template is a baseline only. The skill tells Claude to use the company's house format and adapt the structure so that it matches the precedent or seed format exactly.

*Opening.* After a title and a date comes the statement of who is acting and under what authority:

```
The undersigned, constituting all of the members of the
[Board of Directors / [Committee]] of [Company Name], a [State] [corporation /
limited liability company] (the "Company"), hereby adopt the following
resolutions by written consent pursuant to [Section X of the [State] General
Corporation Law / applicable operating agreement], in lieu of a meeting:
```

*Body.* "WHEREAS" recitals give the background in one or two sentences, covering the relevant facts and why the board is being asked to act. A "NOW, THEREFORE, BE IT RESOLVED" clause then states the specific action, and "RESOLVED FURTHER" clauses implement it. When one consent covers several actions, the WHEREAS/RESOLVED block repeats for each additional one.

*Standard clauses.* Two "RESOLVED FURTHER" clauses come prewritten. The first authorizes and directs the officers to take all actions and to execute and deliver all documents they deem necessary or appropriate to carry out the resolutions. The second ratifies, confirms and approves actions that officers previously took in connection with them.

*Close.* A final paragraph permits execution in one or more counterparts that together form one instrument, and it deems electronic signatures to be originals. Each required director or committee member gets a signature block with a name, a title if applicable, and a date.